**I'm poking around Anthropic's knowledge-work-plugins repo and found a file called `client-view-basic.md` in the Zoom plugin. Is it a full integration guide I can build my whole app from?**

No, it is deliberately small. The Client View (Basic) example, at `partner-built/zoom-plugin/skills/meeting-sdk/web/examples/client-view-basic.md` in the `anthropics/knowledge-work-plugins` repository, describes itself as a minimal "get it to join" shape for Client View, the Zoom Meeting SDK web option that gives the classic Zoom Web Client look. Its purpose is to be the smallest possible starting point, which you use before layering in more configuration. For the full integration and the configuration knobs, the example points you to `../client-view/SKILL.md`.